A screenwriting assistant lists several backup models, and its developer wants a report that separates "a backup wrote the scene" from "nobody would write it." She has been guessing from phrases in the reply text.

Server-side fallback, a Claude API beta enabled by the header `server-side-fallback-2026-07-01`, retries a refused request on another model and records the outcome in the response structure. When a fallback model answers, `content` has one `fallback` block per model that declined. The attempt list, `usage.iterations`, shows a `message` entry for each of those models and then a `fallback_message` entry.

If all the models decline, `content` has one `fallback` block per handover, and the iterations look the same. A `fallback_message` entry therefore doesn't prove success. The report should also check `stop_reason`, which is `refusal` when every model declined.